Loading skills automatically from GitHub, pinning the inference location and setting session budgets all became supported in Anthropic's Ruby SDK on 2026-08-07. Advisor tool support was listed in that release too, following the beta advisor tool's first appearance on 2026-04-09 in version 1.32.0. The August release that grouped these features was Anthropic Ruby SDK version 1.61.0.